`linkedin-wasted-spend` is a skill in LinkedIn Ads Skills by PaidSync.ai, a plugin listed in the Claude marketplace. The listing says it finds where a LinkedIn ad account spends without return. Examples of what it looks for include campaigns and ads that have cost but no leads or conversions, and spend on job titles, seniorities and companies outside the ideal buyer.